MCP protocol version 2026-07-28 became what Claude Code's cloud session and Remote Control MCP connectors negotiate by default, for installs that fetch no flags, in version 2.1.299 (October 14, 2026). Anyone on such an install who does not want the connectors negotiating that version can decline it by setting `MCP_PROTOCOL_NEGOTIATION=legacy`.